**Anthropic Human Review** can take up to 2 hours to turn off. This matters when a workspace switches to customer-owned storage under Enterprise Frontier Safeguards (EFS, in beta), which keeps Sealed Safety Data in a bucket in your own cloud account, and the same change also disables review. Until review is off, Anthropic's review team might still review the workspace's data.